# The Claude Code command menu

Claude Code groups its commands in one menu, which opens when you type `/` at the start of the prompt input. The menu shows the commands available to you, and any letters typed after the slash filter the list.

Entries come from several origins. Claude Code's built-in commands appear alongside skills, both the bundled ones and those that users have written. Plugins and MCP servers can contribute commands as well, and those show up in the same list.

Two people running Claude Code may see different built-in entries, because some built-in commands depend on the platform or the plan. The menu is also deliberately incomplete: a few commands that are available are hidden from it by design. Such a command runs when you type its full name.

The keyboard is not the only way to choose an entry. In fullscreen rendering, one of Claude Code's two renderers (the other is the classic renderer), the `/` list responds to the mouse. Hovering over a row highlights it, and clicking the row accepts it. The `@` file suggestion list, which completes file paths, reacts to the mouse in the same way under fullscreen rendering.

Some commands change how input itself works. Voice dictation is an example. Once voice dictation has been enabled, you hold `Space` to record. Running the following command switches to tap-to-toggle, where you tap the key instead of holding it:

```text
/voice tap
```

`Space` is the default dictation key, and it can be rebound.